A technical writer reviewing a pull request sees a new contributor's name, link and profile picture being added to the Claude Cookbooks repository (anthropics/claude-cookbooks), and she wants to confirm the record has the right shape. That record belongs in `authors.yaml`, and the repository's `add-registry` command shows its format:

```yaml
github-username:
  name: Full Name
  website: https://github.com/github-username
  avatar: https://github.com/github-username.png
```

Each entry is keyed by the author's GitHub username and carries three fields. `name` is the full display name. `website` is either a GitHub profile URL or a personal website. `avatar` defaults to `https://github.com/<username>.png`, with the author's username filled in. The key matters because the `add-registry` command has Claude look for the username as a key when checking whether an author is already present. The writer can check the pull request against these three fields and the username key.